# A Letter to a Teammate Writing Their First Hill-Climb Report

You have finished your first `/claude-api hillclimb` run, the loop that improves a Claude-powered app by running a fixed eval, reading failures on the train cases, changing something and running again. Here is what I look for when I read the write-up.

I read your first line as your claim, so put the test split there. Those are the held-out cases you never opened while iterating. Give me the test score at baseline, the test score at the winning round, a confidence interval for each, and the delta. Your train numbers will be tempting to lead with, but they belong lower down as supporting detail.

Next I want to know what is in the codebase right now. List only the changes that are actually applied, and copy in the one-sentence "why" you recorded in each round's `change.md`. If a line says "reworded the system prompt," I will send it back, because it names the edit without saying why the edit helps. The app's owner decides whether to merge by reading this report, so each reason has to be specific enough to trust.

Then show me the improvement. Choose two or three prompts and place the baseline transcript beside the transcript from the winning version. Pick cases where the behavior you were targeting is visible. If a change was meant to stop the app from skipping a required step, choose a case where the baseline skips it and the winner does not. With the pairs in front of me I can see the quality change myself instead of taking the score on faith.